BlazeSQL is called "a comprehensive Business Intelligence layer" in the Blaze SQL listing in the Claude marketplace. Beyond letting Claude query a database or warehouse, the listing says the product enables visualization, dashboards, advanced statistical analysis, predictive analytics and scheduled reports. It also names custom reports in two forms, PDF and interactive HTML.